A risk officer at a mining company is asked to sign off on AI-written hazard summaries and raises the obvious objection: what if the system states something that never happened? Mark Richards, CEO of Presien, named the same concern in Anthropic's case study of his company. "In a safety-critical industry, a hallucinated insight is potentially dangerous," he said. A hallucinated insight is a conclusion the model presents without basis in the real data. Presien runs computer vision on construction and mining machinery, and in its /loop platform Claude connects through MCP servers to stored detection events, machine telemetry, company safety policies and government regulations, cross-referencing events against company documentation to determine what action is needed.